An estimate of prompt-caching savings on the Claude API needs an outside check before it goes into a report. The useful question is whether the projected reduction is plausible next to what agentic workloads have achieved in published runs, which is cost falling several-fold when most reads hit the cache. That condition matters, since the result is tied to high hit rates. The benchmark is Anthropic's published agent-loop range, and it bounds the estimate without replacing the calculation from the workload's own shared input.